**Does Claude Tag removal behave any differently for channels that several workspaces share through Enterprise Grid? I've only handled single-workspace channels so far.**

It differs in two ways. First, the deletion may be incomplete: the memory and other data of a Slack channel shared across an Enterprise Grid can remain after removal.

Second, the usual check before removal isn't enough. Normally you call List Slack Workspaces with `include_inherited` set to `true` and read the workspace's `enabled` setting to see what the channel will inherit. For a Grid-shared channel, that result doesn't show that Claude will stay off. If Claude must stay off, keep the channel in Claude Tag and limit Claude in it.

The Claude Tag API is a beta available only to Claude Enterprise organizations.